**An edit after a rename removes the warning in a Claude Tag update**

`acme/web` becomes `acme/web-legacy`, a new repository claims `acme/web`, and someone then changes the Bundle's list, so the Bundle stores `acme/web-legacy`. Sending `["acme/web"]` now succeeds if you're allowed to add it: the newcomer is granted and the legacy repository is dropped. A former name also passes when the renamed repository's current name accompanies it, or when it is the middle name of two renames with no stored-name update between them. These are accepted former names in Update Bundle Repositories, part of the beta Claude Tag API for Claude Enterprise organizations.